Anthropic released the Usage and Cost API for administrators on August 18, 2025. It allowed them to monitor their organization's usage data and cost data on the Claude Platform programmatically. A second release for administrators shared the date: the Admin API gained a new endpoint whose job was retrieving information about the organization.